**My understanding is that Claude prompt caching always means picking a content block and attaching the marker by hand. Is that still the only way in Ruby?**

No, block-level markers are one of two options. The Anthropic Ruby SDK's `messages.create` also accepts `cache_control:` as a top-level parameter, alongside `model:`, `max_tokens:` and `messages:`. When you pass it there, the cache marker is placed automatically on the last cacheable block of the request, so you don't have to find that block yourself.

Manual placement remains available. To cache a system prompt explicitly, for example, you put `cache_control: { type: "ephemeral" }` on the last text block of the `system_:` array. The choice is between automatic placement through the top-level parameter and explicit placement on a block that you select.